**Q: Anthropic wrote the compose file for Claude Platform MCP tunnels, so I can treat it as security-approved and ship it as is, yes?**

Treat it as a starting point. The Docker Compose file for MCP tunnels (research preview) is one reference approach, and you are responsible for adapting it to your organization's security requirements. It does harden the tunnel stack containers (`setup`, `cloudflared` and `mcp-proxy`): images are pinned by SHA-256 digest, and each runs as non-root with a read-only filesystem, no Linux capabilities and privilege escalation disabled.

```yaml
user: "65532:65532"
read_only: true
security_opt:
  - no-new-privileges:true
cap_drop:
  - ALL
```

Whether those measures are sufficient for your environment is for you to judge.